An events company creates a Slack channel per conference and sets Claude up in each one. Its script tracks its own request count carefully, yet a channel setup was still rejected as too frequent. The hard-coded three-second pause before retrying sometimes fails too.

Two details of the Claude Tag API, in beta for Claude Enterprise organizations, apply. First, a request to set up a channel can return `429` because of Slack's own rate limits, in addition to the API's read and change budgets. Staying inside those budgets doesn't rule the error out.

Second, the response states the wait. After any `429`, whatever caused it, the script should read the `retry-after` header, sleep for that many seconds, and resend the request. That value replaces the fixed three-second guess.